**Where the cost of an uploaded file comes from**

Input tokens are what you pay for when a Messages request on the Claude API uses file content, for example a PDF referenced by its `file_id`. The steps around that request cost nothing: the upload, a metadata lookup, a listing, the download of a generated file and the final deletion. Those five free actions are the operations of the Files API.